In mid-September 2026, the founder of a small advisory firm wanted to try Anthropic's new tools for meeting prep, but her firm had no Claude Enterprise license. She wondered how to obtain one and whether timing mattered.

Anthropic's announcement of Claude for Financial Advisors, originally published September 14, 2026, covered both points. Firms without an Enterprise license could request one through a form, and an Anthropic team member would reach out with next steps. Firms that requested a new license before the end of September 2026 would also receive a one-time usage credit to help them get started with the plugin, which bundles advisor skills and connectors into a single install.

The credit had two conditions: the request had to be for a new license, and it had to be made before the end of September 2026. Anthropic recommended Enterprise for registered investment advisers because it includes audit logs that support recordkeeping.